**Q: After I return a tool result, can Claude still see why it decided to call that tool, or is that reasoning gone by then?**

It can still see it, on every Claude model. A tool loop on the Claude API is one assistant turn, and the thinking Claude wrote in that turn's earlier requests remains in the context when the next request is served. Claude is continuing the same response, so it needs the reasoning behind the call.

Your code has a part in this: send the assistant message back whole, with all `thinking` and `redacted_thinking` blocks in their original order. Dropping all the thinking blocks makes Claude lose that reasoning even if no error appears, and editing, reordering, or dropping only some blocks of a run returns a 400 error.